**Q: Which tools come with TreppMCP?**

The Claude marketplace listing for TreppMCP, Trepp's connector for commercial real estate and structured finance data, shows 16 tools. Fourteen of the names begin with `get_` and two begin with `search_`:

- `get_bonds`
- `get_comparables`
- `get_deal`
- `get_entity`
- `get_financials`
- `get_leases`
- `get_loans`
- `get_proforma`
- `get_property`
- `get_usage_summary`
- `get_articles`
- `get_bond_pricing`
- `get_portfolio`
- `get_market_data`
- `search_bonds`
- `search_properties_loans`

All of these tools share a consistent schema and common identifiers that link property, loan and securitization data. Trepp says it is continuously extending the connector and that new tools plug into the same framework.